**Q: I'm designing a schema for Claude's structured outputs. Can I use unions, fixed values and shared definitions, or am I stuck with flat objects of strings?**

You have more room than that. Structured outputs in the Claude API hold responses or tool inputs to a JSON schema, and that schema can use all of these basic types: object, array, string, integer, number, boolean and null.

The keywords `enum`, `const`, `anyOf`, `allOf` and `$ref`/`$defs` are supported as well. Use `anyOf` for unions, `enum` or `const` for fixed values, and `$ref` with `$defs` for shared definitions. References can't be used to build a recursive schema, since recursion isn't supported, and every object needs `additionalProperties: false`.